**Anthropic's inventory agent on Claude Opus 5.5: thinking versus total output**

Anthropic's inventory agent, a Claude API example with adaptive thinking and one `get_record` tool, was measured in a single run on Claude Opus 5.5. The first turn, asking whether MUG-7 would sell out before a reorder landed, used 595 output tokens, of which 99 were thinking. The follow-up about MUG-9 used 733 output tokens, 148 of them for thinking. Thinking was the smaller part of output in both turns. The figures describe that one run only.